Worried about the bill and slow replies, the developer of a ski resort's guest assistant cut the background material in half. Lift descriptions, lodge details and sample answers were trimmed from a prompt whose opening was identical on every call.

The material can go back in. Prompt caching lets the Claude API resume from a prompt prefix that is already cached instead of processing it again, which reduces both cost and processing time. It is especially useful for four kinds of workload:

* large amounts of context or background information, like the resort details
* prompts with many examples, like the sample answers
* repetitive tasks with consistent instructions
* long multi-turn conversations

In the Messages API, the developer opts in with `cache_control`, at the top level of the request or on content blocks. Entries last 5 minutes by default and are refreshed at no extra cost when used.